**One of our internal apps has no API at all. That rules out automating it with Claude, doesn't it?**

Not necessarily, because the Claude Platform has a capability built for that case. It is called computer use, and Anthropic describes it this way: "Let Claude see and operate a browser or desktop to automate work in applications that have no API."

So where tool use has Claude interact with external tools and APIs, computer use has Claude work through a browser or desktop itself. It is listed among the capabilities for developers who build with Claude through the Messages API.